List Workspaces, part of the Claude API's beta organization API, can be called with curl at `https://api.anthropic.com/v1/organizations/workspaces`. The example request sets `anthropic-version` to `2026-10-21` and authenticates with an `Authorization: Bearer` header whose value comes from the `ANTHROPIC_API_KEY` environment variable. With no query parameters, the defaults apply: 20 items per page, with archived Workspaces and the default Workspace excluded.

```bash
curl https://api.anthropic.com/v1/organizations/workspaces \
    -H 'anthropic-version: 2026-10-21' \
    -H "Authorization: Bearer $ANTHROPIC_API_KEY"
```